**What are my options for letting Claude call my functions from Ruby?**

I keep hearing about "tools" and I'm not sure where to begin. Is there one standard pattern in the Anthropic Ruby SDK, or several?

**Answer:** Tools are the feature that lets Claude call external functions, and the Ruby SDK gives you three approaches.

1. Manual tool handling means you handle the tool calls yourself after `client.messages.create` returns.
2. Streaming tools, through `client.messages.stream`, deliver the tool input as it streams.
3. The auto-looping tool runner, `client.beta.messages.tool_runner`, executes tools automatically and continues the conversation. This approach is in beta.

Pick manual handling to run each call in your own code, streaming to see the input while it arrives, or the beta runner to have the loop handled for you. All three take `Anthropic::BaseTool` instances in `tools:`.